**Decision guide: choosing the value for an `<answer>` element**

Under the MCP Server Evaluation Guide in the mcp-builder skill (Anthropic's anthropics/skills repository), an evaluation of an MCP server is written as XML. The root is `<evaluation>`, and every `<qa_pair>` inside it carries one `<question>` and one `<answer>`:

```xml
<evaluation>
   <qa_pair>
      <question>Find the project created in Q2 2024 with the highest number of completed tasks. What is the project name?</question>
      <answer>Website Redesign</answer>
   </qa_pair>
</evaluation>
```

Three checks help settle what belongs in the answer slot.

**Is the candidate a complex structure?** A list of values, a list of IDs or strings, a complex object and natural language text are all disallowed by default. The exception applies only when the answer can be straightforwardly verified by direct string comparison and can be realistically reproduced. It should also be unlikely that an LLM would give the same list in any other order or format.

**Can a person read it?** Prefer names, datetimes, file names, message strings, URLs, yes/no, true/false or a/b/c/d. An opaque ID is acceptable, though the vast majority of answers in the file should be human-readable.

**Does it add variety to the set?** Answers must be diverse in modality and format while each remains a single verifiable value. The guide lists options by concept:

| Concept | Possible answer values |
|---|---|
| User | user ID, user name, display name, first name, last name, email address, phone number |
| Channel | channel ID, channel name, channel topic |
| Message | message ID, message string, timestamp, month, day, year |

The sample answer `Website Redesign` clears the first two checks, since it is one value and a readable project name.